**Q: Claude Code can't refresh my login and mentions a full disk. Can't I just log in again to get past it?**

Logging in again won't help while the disk is full, because Claude Code couldn't save the new login. The message says so itself:

```text
Could not refresh your login: the disk that holds the Claude Code config directory (~/.claude by default), or your disk quota on it, is full · Delete files you no longer need on that disk, then try again · Signing in again won't help
```

Free up space on the disk where the config directory lives, then send your message again. If a script hit the error, rerun its `claude -p` command after clearing space.